Nadia wants to shrink her agent's requests by discarding history that the API has already summarized. Her first attempt cut the list at the summary and left a conversation that opened with an assistant message.

The Claude Cookbook's `truncate_to_last_compaction` pattern for the Claude Messages API handles this. It applies to server-side compaction (beta `compact-2026-01-12`), which places its summary in a `compaction` block. The Python helper searches backwards for the latest block whose `type` is `"compaction"` and drops the history before it. It always keeps `messages[0]`, the original user prompt, so the request still starts with a user turn.

```python
def truncate_to_last_compaction(messages: list[dict]) -> list[dict]:
    for mi in range(len(messages) - 1, 0, -1):
        content = messages[mi].get("content")
        if not isinstance(content, list):
            continue
        for bi in range(len(content) - 1, -1, -1):
            blk = content[bi]
            if isinstance(blk, dict) and blk.get("type") == "compaction":
                trimmed = {**messages[mi], "content": content[bi:]}
                return [messages[0], trimmed, *messages[mi + 1 :]]
    return messages
```

With no compaction block present, the messages are returned unchanged.